**Who writes what: dividing the work under Learning Output Style**

Learning Output Style is a Claude Code plugin in the claude.com plugin marketplace. It provides an interactive learning mode that asks the user for meaningful code contributions at decision points, and its listing says that it mimics the unshipped Learning output style. According to that listing, the plugin sorts code into two kinds and treats them differently.

**Code worth writing yourself**

- Algorithm choices
- Design patterns
- Data structures

**Boilerplate that Claude should handle directly**

- Configuration
- CRUD operations (create, read, update and delete)
- Obvious implementations

The first group is where the user is asked to contribute. The plugin is meant to build hands-on skills, and the listing names three things that users implement themselves to develop those skills: business logic, error handling strategies and architectural decisions. The second group is routine code, which Claude takes on without handing it to the user.

Claude also has a part in the first group. When it requests a contribution, it sets up the file context with function signatures, the lines that declare a function, and it explains the trade-offs involved. The comparison therefore comes to this: for boilerplate, Claude writes the code, and for a decision point, Claude prepares the file and lays out the trade-offs while the user writes the implementation.